**`quickdesign meta publish-status`**

`quickdesign meta publish-status <jobId> --watch` tracks a Meta publish job started from the QuickDesign CLI. Adding `--wait` to `quickdesign meta publish` does the same tracking inline. A job is terminal once `completed_tasks + failed_tasks === total_tasks`. Individual tasks pass through a fixed sequence of statuses, and any task that fails carries an `error_message`.

```bash
quickdesign meta publish-status <jobId> --watch --human
```

```
pending → uploading_media → creating_adset → creating_ad → completed | failed
```